A release engineer named Tobias attaches a shared configuration folder to his Claude Code sessions and wants the plugins it turns on to load. Relaunching with the same `--add-dir` argument changes nothing.

Claude Code v2.1.319 or later skips plugin settings in an added directory until trust for that directory is saved: marketplace entries in `extraKnownMarketplaces`, and, in an interactive terminal session, `enabledPlugins` entries set to `true`. To save trust, Tobias starts a Claude Code session in the folder itself and accepts the workspace trust dialog. If no dialog appears, he sets the trust key himself.

One exception applies to his review work. A directory inside a pull request worktree can be skipped even after it has been trusted. When Tobias reviews from such a worktree, he should pass his main checkout's copy of the folder to `--add-dir` instead.